A school bus operator connects its route-planning server to claude.ai in August and wants the link to last the school year without anyone touching certificates by hand.

In a Claude Enterprise MCP tunnel on Docker Compose, the proxy's server certificate lasts 90 days, so it has to be renewed during the year. The stack's setup component has a `renew-cert` subcommand for this:

```bash
cd /path/to/mcp-tunnel && docker compose run --rm -T setup renew-cert --output=dir:/data --renew-before=720h
```

With `--renew-before=720h`, the command renews the certificate once 30 days or less remain. The engineer has to schedule it daily, with the real deployment directory in place of the placeholder path.

One option is exempt. An install that uses your own server certificate runs no setup component and no renewal job, and you renew that certificate yourself before it expires.